A 1M-token context window is available to Python Agent SDK sessions by two routes. Some models offer a `[1m]` variant, for example `claude-opus-4-6[1m]`, and selecting that variant provides the window. Other models come with the window by default, for example `claude-opus-5-5`, although sessions on `claude-opus-5-5` compact near 400K tokens by default. Both routes come down to the value set in the `model` field of `ClaudeAgentOptions`.

```python
from claude_agent_sdk import ClaudeAgentOptions

options = ClaudeAgentOptions(model="claude-opus-4-6[1m]")
```